# Design note: a minimal network policy for claude.ai and Claude Desktop

**Context.** A network team keeps its allowlist short and wants to know which hosts it can deny while staff still use claude.ai in a browser and the Claude Desktop app. The Anthropic CDN hosts that deliver the apps themselves, including `assets-proxy.anthropic.com` and `*.claudeusercontent.com`, stay open. Three other groups were considered.

**Widgets.** Both apps render certain tool results in the conversation as interactive widgets, among them the MCP Apps that some connectors provide. These load from generated subdomains of `claudemcpcontent.com`. Denying `*.claudemcpcontent.com` has a contained effect: the widgets don't load, and the remainder of the app continues to function. Staff use connectors with MCP Apps daily, so the team allows the entry.

**Fonts.** The team denies `fonts.googleapis.com` and `fonts.gstatic.com`, the optional Google Fonts hosts that artifacts may request, and accepts fallback typefaces. The rule rejects requests quickly and does not drop them silently. A silent drop would delay the page's first render, while a fast rejection makes the font request fail immediately.

**Libraries.** Artifacts may load JavaScript libraries from `cdnjs.cloudflare.com`, `cdn.jsdelivr.net`, `cdn.tailwindcss.com`, `code.jquery.com`, `unpkg.com` and `cdn.plot.ly`. The team denies these for now, knowing that artifact features depending on a library will not work. This rule also uses a fast rejection, so a blocked library request fails at once.

| Host group | Decision | Block style |
|---|---|---|
| `*.claudemcpcontent.com` | Allow | Not applicable |
| Google Fonts hosts | Deny | Fast rejection |
| Library hosts | Deny | Fast rejection |